**Worked example: one request under the support-desk diagnostics prompt in single-agent-loop-kit**

Suppose that the device diagnostics specialist of Tamberwick Home, the fictional company in the support desk example of Anthropic's `single-agent-loop-kit` repository, is given a serial number, and that the device's log holds two ERR lines with different error codes and one WARN line. The prompt in `examples/support-desk/app/prompts/diagnostics.md` directs the agent through these steps.

1. The agent fetches the device log for that serial number. In this example the backend, `app/backend.py`, is in memory and deterministic, so every run sees the same device logs.
2. It sorts the lines by their label. According to the prompt, "Error codes that matter are on ERR lines," and "WARN lines are informational." The two codes on the ERR lines are therefore the ones to pursue.
3. Each code gets its own lookup, since the prompt asks the agent to look up every error code it finds.
4. The agent writes its report. For both codes it gives three things: the code, what it means and the fix.
5. Two limits shape that report. Five sentences is the most it may run to, and log lines may not be pasted into it.

These steps describe what the prompt asks for, and they are not a recommended design. The specialist is one of six subagents that sit behind a router in `app/`, which the example's README labels the "before" system. Its gaps are left in so that it can be audited, and the README says not to copy it as a starting point.